An integration that checks stored claude.ai Security posture events against current control results touches two Compliance API sources, and its Compliance Access Key has to be authorized for each. One way is to combine `read:compliance_activities`, accepted by the Activity Feed, with `read:compliance_org_data`, accepted by the results endpoint. The other way uses a single scope that the feed and the endpoint both accept, `read:org_audit`.